After Claude requests a tool, the application needs to know which tool was chosen and with what arguments. In the Anthropic Python SDK, the tool appears in a `name` field and the arguments in `input`, for example `{'topic': 'Miami Grand Prix 2026 race winner'}` from Claude Haiku 5.5. Alongside them are an `id` with the prefix `toolu_`, a `caller` such as `DirectCaller(type='direct')`, and `type='tool_use'`. The object carrying these five fields is a `ToolUseBlock`. Given a `client.messages.create` result named `response`:

```python
for block in response.content:
    if block.type == "tool_use":
        print(block.id, block.name, block.input)
```